A dispute has settled, and the lawyer who ran it wants it out of her working set. She hesitates, because she may want to look back at who the parties were.

Closing the matter in Anthropic's `litigation-legal` plugin keeps the files. She runs the command with the matter's slug, its short hyphenated name:

```
/litigation-legal:matter-workspace close zenith-renewal
```

The `matter-workspace` skill tells Claude to move the folder `matters/<slug>/` to `matters/_archived/<slug>/`, both under `~/.claude/plugins/config/claude-for-legal/litigation-legal/`, and to log the close date in the matter's `history.md`, its dated log of events. The subcommand archives and never deletes. The skill's notes say "Archiving is not deletion" and give the reason: closed matters remain readable for retention and conflicts purposes. They are simply no longer active.